**Q: `flatten_asm`: where do the instrument columns come from?**

They come from the `device-system-document` inside the technique's aggregate document. `flatten_asm` is the Python function in the flattening guide of the instrument-data-to-allotrope skill (bio-research plugin, anthropics/knowledge-work-plugins) that converts hierarchical ASM JSON into a flat table. In this excerpt, `agg_doc` is the aggregate document, for example the contents of `cell-counting-aggregate-document`:

```python
device = agg_doc.get("device-system-document", {})
device_info = {
    "instrument_serial_number": device.get("device-identifier"),
    "instrument_model": device.get("model-number")
}
```

Two fields are mapped. The ASM field `device-identifier` becomes the column `instrument_serial_number`, and `model-number` becomes `instrument_model`. In the guide's cell-counting example, the device identifier `VCB001` fills the serial number column and the model number `Vi-CELL BLU` fills the model column.